Amara maintains a skill that her marketing agency's developers use for campaign briefs. She is curious which versions people actually fetch, and so far her method has been to ask around at the weekly meeting.

The Claude Compliance API keeps a record of those fetches. Its activity `platform_skill_version_content_downloaded` means that the content of a skill version was downloaded through the Skills API. Amara can list these from the activity feed:

```
GET /v1/compliance/activities?activity_types[]=platform_skill_version_content_downloaded
```

Every record has `skill_id`, the tagged ID of the skill, and `version`, the version whose content was downloaded. She keeps the records that match her skill's ID and groups them by `version`. Each record also has an `actor`, and `created_at` is optional. To get a complete count, she continues through the pages until `has_more` is `false`.